# Why `POST` can stop working after allowing a host

A Claude Tag session whose `POST` requests to a host were permitted only by its environment can lose them once a Bundle allows that host by name. Such an allow defaults to `GET`, `HEAD` and `OPTIONS`, and the other methods that the environment alone had permitted are stopped. The rule responsible is a Bundle Domain, the network rule added through the beta Claude API endpoint Create Bundle Domain. To keep `POST` covered, list it in `match.methods`, or set that field to null for every method.

```json
{
  "action": {"type": "allow"},
  "match": {
    "hosts": ["example.com"],
    "methods": ["GET", "HEAD", "OPTIONS", "POST"]
  }
}
```